**A lapsed accepted risk can still appear in results**

After a `lapsed` activity with `accepted_risk`, the Security posture endpoint may keep showing the attestation at the earlier activity's time with `state` `setting_changed` or `check_passing`. Nothing is wrong. Neither is anything wrong when `attestation` is `null` after `lapsed`, after `cleared`, or with no stored activity, though the last two exclude `failed` with a `null` `current_value`. An `attested`, `changed`, or `renewed` activity agrees when its `created_at` equals `attested_at`, its `status` pairs, and `state` is `in_force` (or `null`). The Compliance API daily check calls all of these Match.